On-demand compaction, which has Claude summarize a conversation when the application asks, is offered in beta on the Claude API, Amazon Bedrock, Claude Platform on AWS, Microsoft Foundry, and Claude Models on Google Cloud in both its Anthropic managed and Google managed forms. On Amazon Bedrock's `bedrock-runtime`, access is through the InvokeModel API, and the beta, `compact-2026-09-04`, is sent in the request body.